**Tool search stays off whatever you put in `ENABLE_TOOL_SEARCH`**

If a Claude Agent SDK agent never discovers tools on demand and your own `ENABLE_TOOL_SEARCH` value makes no difference, another variable may be holding tool search off. You can't beat that variable by changing `ENABLE_TOOL_SEARCH`. An organization can leave tool search enabled despite it by using managed settings, which requires Claude Code v2.1.227 or later and depends on your sign-in and connection method. The variable with this effect is `CLAUDE_CODE_DISABLE_EXPERIMENTAL_BETAS`.